**Q: Writing error handling for eligibility list reads on the Claude API. Which failures are specific to this call, and where in the response do I find the code?**

The beta Get Eligibility List endpoint, `GET /v1/user_profiles/eligibility_lists/{eligibility_list_id}`, has two error codes of its own:

| Code | HTTP status |
| --- | --- |
| `eligibility_list_not_found` | 404 |
| `authorization_check_unavailable` | 503 |

Both appear in the response body as the value of `error.details.error_code`, so that is the field to match on. These two are not the only possible failures, because any method can also return the Claude API's general HTTP errors. Keep a fallback branch for those. The endpoint is callable only by platforms that Anthropic has approved for this.